An app that needs to support signing in with Claude (beta) has to be created in a first-party Claude API organization, because Claude Platform on AWS doesn't currently offer that capability. For ordinary API calls on Claude Platform on AWS, two authentication methods exist: an API key or SigV4. OAuth is not one of the choices on this platform.